**Q: One of our teams has its own workspace in our Claude API organization, and they keep asking me what rate limits it has. Is there a call that shows the limits for that workspace alone?**

There is. The operation is called List Workspace Rate Limits, and it lists a single workspace's rate limits:

```
GET /v1/organizations/workspaces/{workspace_id}/rate_limits
```

Put the team's workspace ID in place of `{workspace_id}`. This endpoint is separate from List Organization Rate Limits, `GET /v1/organizations/rate_limits`, which lists Messages API rate limits for the organization. If you then need to change a workspace's overrides, that is a `POST` to `/v1/organizations/workspaces/{workspace_id}/rate_limits/{rate_limit_id}`.